**Q: I run the network for an agency on Claude for Government. Our secure web gateway allows web search by URL path. What do I need to allow for Claude Desktop and Claude Code?**

Claude for Government release 2026.11.03.1 changed how Claude Desktop and Claude Code connect to web search. If a firewall or secure web gateway rule allows web search by URL path, add your Claude for Government address followed by this path to that rule:

```
/gateway-api/mcp/web-search
```

After that release, Claude Desktop asked members with web search on to relaunch once. Also tell your help desk that after **Sign out everywhere**, relaunching Claude Desktop brings web search back.